Bus timetables change every quarter, and the developer of a transit Q&A bot is hunting for a call that overwrites the stored timetable and gives it a new name while keeping the same ID.

The Files API offers no such call. Files cannot be modified or renamed after upload, so changing content takes a replacement: upload the new timetable with `POST /v1/files`, point the bot's Messages requests at the new `file_id`, and delete the old file. The last step in Python, with the old ID:

```python
client.files.delete(file_id)
```

Deleted files cannot be recovered, so the switch should be confirmed first.

Two caps shape the routine. Each file can be at most 500 MB, and total storage is 1 TB for each organization. Clearing out superseded timetables keeps old quarters from piling up against that total.